When clinic students use a skill from another plugin, the supervisor's guide records three things in table columns: the skill written as `plugin:skill`, the situation in which students use it, and the supervision wrapper, meaning the review that applies. Court information has its own place. The guide lists courts taken from CLAUDE.md or added for the practice area, followed by pointers to that area's local rules and forms. These are the `## Cross-plugin checks` and `## Local rules and jurisdiction` parts of the file that `/legal-clinic:build-guide` writes in the legal-clinic plugin of Anthropic's claude-for-legal repository.